**`stop_reason` on the last response of a resumable turn**

`stop_reason` decides what a client does after the final response of a Resumable Messages turn. In this Claude API beta, one assistant turn can span several requests, and the final response is the one with no `available` resumption token. Six values send the client to the feature's stop-reason rules: `tool_use`, `refusal`, `model_context_window_exceeded`, `max_tokens`, `server_timeout` and `pause_turn`. The `refusal` value comes with a firm restriction, which is that the client must not run the tool calls of a refused response.